A machine slowing down under several simultaneous bash commands may be feeling the effect of how Claude's latest models handle tools. When calls do not depend on each other, these models run them together, whether that means shell commands, a batch of file reads, or multiple speculative searches for a research question. Adding "Execute operations sequentially with brief pauses between each step to ensure stability." to the prompt reduces it. On Claude Platform, the behavior is called parallel tool calling.